Only one team will take part in the AI trial that Emeka is planning at a consumer goods company, and he worries that the rest of the business will never notice it. Anthropic's Enterprise AI Transformation Guide recommends designing pilots that reveal possibilities beyond their immediate scope. Its reasoning is that cross-pollination of ideas, where one function's results prompt another's thinking, drives organic expansion beyond initial implementation plans.

The guide gives two illustrations. When legal teams see marketing's success with content generation, they begin imagining contract automation applications. When engineering demonstrates code review acceleration, finance envisions automated report generation. Emeka can apply this by designing his single-team pilot so that other departments are able to see the work and its results, and recognize uses for AI in their own tasks.